**Sent in the request, never read by Claude**

A thinking block's reasoning is about the content Claude had before it. Two things can sit in a Claude API request without being part of that content: a marker that indicates where to cache, and a deferred tool that hasn't been referred to. They are `cache_control` and a tool marked `defer_loading: true`. Neither counts as a change in the prefix check, which models with preserved thinking such as Claude Fable 5.2 run on returned thinking. Once something refers to the deferred tool, it enters Claude's context and is no longer exempt.